**Bash permission rules in Claude Code 2.1.113**

Bash permission rules in Claude Code became stricter with three security changes in version 2.1.113. Deny rules match commands wrapped in `env`, `sudo`, `watch`, `ionice`, `setsid` and similar exec wrappers. `Bash(find:*)` allow rules no longer auto-approve `find -exec` or `-delete`. On macOS, `/private/{etc,var,tmp,home}` paths count as dangerous removal targets under `Bash(rm:*)` allow rules.